A penetration tester is assessing a Windows developer machine where commands run inside a sandbox. She needs to know how outbound connections are blocked and where the blocking stops.

On Windows, Anthropic Sandbox Runtime (`srt`) uses a machine-wide Windows Filtering Platform (WFP) filter set. It blocks outbound connections made by processes running as the `srt-sandbox` account, the dedicated local user under which sandboxed processes run. The one exception is loopback to the proxy port range. The proxies listen inside that range, creating a controlled channel for network access. The README states two gaps that belong in her report. The filters do not follow a sandboxed process that puts a different token on a thread before creating a socket, and they do not follow traffic that a system service carries on the process's behalf.